An internal MCP server that hangs leaves a tool call stalled while the agent waits for its `user.custom_tool_result`. For a Claude Managed Agents (beta) self-hosted sandbox worker that serves the server's tools as custom tools, the remedy is a time limit on the MCP client, which turns the hang into an error result and makes the failure quicker and clearer. The Python argument for this is `read_timeout_seconds`.

```python
from datetime import timedelta
from mcp import ClientSession

ClientSession(read, write, read_timeout_seconds=timedelta(seconds=60))
```